`.ignore` files and `permissions.deny` rules are the tools Anthropic recommends for keeping generated files, build artifacts and third-party code out of Claude Code's view. When the `permissions.deny` rules are committed in `.claude/settings.json`, the exclusions are version-controlled, and every developer on the team gets the same noise reduction without configuring it. In some codebases the generated files are themselves what is being developed. Developers who work on code generators can override the project-level exclusions in their local settings, which does not affect the rest of the team.